**One place to catch what went wrong in a session**

Night-shift engineer Gustavo gets paged when his invoice-processing agent on Claude Managed Agents goes quiet for ten minutes. The silence timer tells him nothing about the cause.

Problems during session execution are reported as `session.error` events, which he can fetch from the Claude API's beta List Events endpoint:

```
GET /v1/sessions/{session_id}/events?types[]=session.error
```

Each event has an `error` object that is one of 20 variants. Variants such as `unknown_error` and `model_overloaded_error` have three fields: `type` identifies the kind of error, `message` is a human-readable description, and `retry_status` says what the client should do next. `retry_status` is an object whose own `type` is `retrying`, `exhausted` or `terminal`. His alert can display `message` and choose its urgency from `retry_status`.